The MoSPI listing in the Claude marketplace, which offers India's official statistics through natural language, states where its data originates. It says that all data comes directly from the Ministry of Statistics and Programme Implementation (MoSPI), Government of India. The listing names the eSankhyiki portal as the route by which that data arrives.